**The "setup issues" line is gone from Claude Code's startup screen**

*There used to be a line under the logo telling me about setup issues. It vanished after an update, so my config is fine now, right?*

Not necessarily. Claude Code 2.1.183 (June 19, 2026) removed that startup line altogether, so its absence says nothing about the state of your configuration. There are two ways to see configuration issues instead. You can run the doctor command inside a session:

```
/doctor
```

Or you can use the `--debug` flag. If the old line was reporting something before you updated, run `/doctor` to see whether the problem is still there.